**Q: Never written an MCP server. Could someone walk me through the Python sample used to test MCP tunnels on Kubernetes?**

Here is `hello_server.py` in full:

```python
from mcp.server import MCPServer

mcp = MCPServer("hello-server")


@mcp.tool()
def hello(name: str = "world") -> str:
    """Say hello to someone."""
    return f"Hello, {name}!"


if __name__ == "__main__":
    mcp.run(transport="streamable-http", host="0.0.0.0", port=9000, stateless_http=True)
```

`MCPServer("hello-server")` creates the server. The `@mcp.tool()` decorator turns `hello` into a tool with one string argument, `name`, which defaults to `"world"`. The `mcp.run` call starts the server with the `streamable-http` transport on host `0.0.0.0` and port 9000, with `stateless_http=True`. It depends on the `mcp` package, installed with `pip`. The sample is meant for testing a Helm-installed MCP tunnel on Claude Platform, a research preview feature.